`rolling_mean.py` is a script of roughly 20 lines that ships with the `forecasting` skill in the StockPilot workshop. It serves Path A, the route where the agent computes a short-horizon, non-seasonal, non-promo forecast itself. The script takes a SKU and a horizon in days as arguments:

```bash
python .claude/skills/forecasting/rolling_mean.py SKU-0057 14
```

The skill puts the cost at one Bash call and about 200 tokens, with no subagent, and invites the agent to read the script if it wants to adapt it.